# Worked example: a Java Converse application moves to Claude Platform on AWS

A Java application streams replies from `claude-haiku-4-5` through the Converse API on Amazon Bedrock's `bedrock-runtime` integration and signs its requests with SigV4. The team is moving it to Claude Platform on AWS, the Anthropic-operated Claude API accessed through an AWS account.

**Dependency.** The new package is `com.anthropic:anthropic-java-aws`. It takes over from the AWS SDK or from `com.anthropic:anthropic-java-bedrock`. A TypeScript team would adopt `@anthropic-ai/aws-sdk`, a C# team `Anthropic.Aws`, a Go team `github.com/anthropics/anthropic-sdk-go/v2/aws`, and a Rust team `anthropic --features aws`. PHP (`anthropic-ai/sdk`) and Ruby (`anthropic`) use the same package names on both platforms.

**Payloads.** Converse and InvokeModel have their own request and response shapes, so the team rewrites both in Messages API format. An application on the other integration, `bedrock-mantle`, skips this step because its request body is already a Messages API body. It changes the base URL, SigV4 service name and model IDs, and adds `anthropic-workspace-id`. The Java team makes those edits too.

**Model ID.** The configured value is `anthropic.claude-haiku-4-5-20251001-v1:0` behind a `us.` inference profile prefix (`global.` is the other option). It becomes `claude-haiku-4-5`. On `bedrock-mantle` the starting value would have been `anthropic.claude-haiku-4-5`.

**Streaming.** `bedrock-runtime` delivers AWS EventStream. The destination sends server-sent events (SSE), matching the Claude API and `bedrock-mantle`, so the EventStream handling is replaced.

**Signing.** SigV4 stays, but the service name moves from `bedrock` to `aws-external-anthropic`. IAM policies switch to that action namespace and add two STS actions.